**Q: Just checking: once the kotlin-lsp CLI is on my machine, the Claude Code plugin starts up by itself on Kotlin files, right? No switch to flip each time?**

Correct. After the Kotlin LSP CLI is installed, the Kotlin LSP plugin activates automatically in Claude Code when you are working with Kotlin files. From then on it supplies code suggestions, error diagnostics and refactoring capabilities as you develop. The automatic activation does depend on that installation step, which is done with `brew install JetBrains/utils/kotlin-lsp` and requires Java 17 or later. The Kotlin files the plugin covers are `.kt` source files and `.kts` script files.